**Design note: packaging team procedures as Agent Skills**

*Fit.* Agent Skills give Claude folders of instructions, scripts and resources through the Claude API. Organizations use them for brand formatting on documents, for notes and reports shaped by company templates, and for in-house analytical procedures. Individuals use them for custom document templates, specialized data pipelines, and conventions for generating or deploying code. Our discounted cash flow (DCF) method belongs in the first group.

*Loading.* On `claude-opus-5-6`, Claude gets each Skill's name and description in the system prompt, and the complete instructions load only when needed.

*Lifecycle in Python.* We create the Skill once, add versions afterwards, and combine it with Anthropic's Excel Skill, `xlsx`.

```python
import anthropic
from anthropic.lib import files_from_dir

client = anthropic.Anthropic()

dcf_skill = client.skills.create(files=files_from_dir("/path/to/dcf_skill"))

# Later, after editing the directory
new_version = client.skills.versions.create(
    skill_id=dcf_skill.id,
    files=files_from_dir("/path/to/dcf_skill"),
)

response = client.messages.create(
    model="claude-opus-5-6",
    max_tokens=4096,
    container={
        "skills": [
            {"type": "anthropic", "skill_id": "xlsx", "version": "latest"},
            {"type": "custom", "skill_id": dcf_skill.id, "version": new_version.id},
        ]
    },
    messages=[
        {"role": "user", "content": "Build a DCF valuation model for a SaaS company"}
    ],
    tools=[{"type": "code_execution_20250825", "name": "code_execution"}],
)
```

The `id` returned at creation serves as `skill_id` from then on, while `new_version.id` selects one specific version. An `anthropic` entry and a `custom` entry sit in the same `container` list and share the code execution tool.

*Open item.* The Excel entry uses `"latest"`. Anthropic Skills are versioned by date, in the format `20251013`, with new releases as updates are made. Before launch we should replace `"latest"` with an exact dated version of `xlsx` for stability.